A music school's lesson page ran video calls for months without trouble. This morning every call fails, though nobody changed the code, and the school's part-time IT administrator sees a message saying the key has been disabled.

The page uses the Zoom Meeting SDK for Web, where this message is "SDK Key is disabled" (Error 3710). Its symptom, as the troubleshooting guide in the Zoom plugin for Claude describes it, is a previously working key that now fails. The cause lies outside the site's code: the app was deactivated in Zoom Marketplace.

The guide gives two steps. First, go to Zoom Marketplace > Manage > Your Apps. Second, re-enable the app or create a new one. The administrator therefore leaves the lesson page's code alone, signs in to Marketplace and looks for the school's app in that list.